A team calling Claude directly through the Claude API saw no price effect from the cloud platform pricing change of September 29, 2025. The customers concerned were those who use Claude on Vertex AI or Amazon Bedrock. What Anthropic added for those two platforms on that date is called global endpoint pricing.